**Shouldn't a tool call sit under the model request that came before it?**

*I assumed a trace goes model request, then tool call as its child, then the next model request. My Claude Managed Agents session uses async tools, and the OpenTelemetry tree doesn't look like that.*

That assumption doesn't match how these spans nest. With async tools in Claude Managed Agents, which is in beta, a call that the API runs has a span whose parent is the turn span in which the call runs. A turn span covers one period of `running`.

The strict ordering doesn't hold either, because the call's span can overlap model requests in time. Look for such a call under its turn span, and don't assume that it ends before the next model request starts.